# Help desk answers: Claude Code on a Claude for Government device

These answers cover the Claude Code command-line tool, which is in early access in Claude for Government, on devices where an administrator has placed managed settings that send users to the agency's gateway sign-in.

**Can I start a cloud session or use Remote Control?**

No. Both need a claude.ai account, and the command-line tool cannot reach features with that requirement when it runs with Claude for Government. Cloud scheduled tasks fall in the same group.

**Can I switch on Fast mode?**

Fast mode is not offered in the command-line tool with Claude for Government.

**Why doesn't Claude Code update itself?**

Background updates are disabled by the managed settings. Your agency may push new versions with its software deployment tooling. It may instead ask you to update the tool yourself: with the standard installer, run this in a terminal.

```
claude update
```

If Claude Code came from a package manager, update it through that package manager. The Claude for Government setup requires Claude Code 2.1.336 or later, and `claude --version` in a terminal prints the version you have.

**My device is leaving the Claude for Government setup. What do I do?**

Sign out first. Each person who uses the device runs this command in a terminal:

```
claude auth logout
```

The managed settings are removed from the device after its users have signed out.